**I left the `description` off my lead agent, since nobody delegates to the lead. Anything wrong with that in Claude Managed Agents?**

Somebody does delegate to it if you roster `{"type": "self"}`: the lead itself. In Claude Managed Agents (beta), that entry in `predefined_agents` lets the lead spawn a copy of itself, and it is listed under the lead's own name. The lead chooses whom to spawn from each roster entry's name and description, so its own `description` can say what a copy is for. An engineering lead created with the Python SDK might pass:

```python
description="Plans and makes code changes and integrates specialist reports. A copy can be spawned to own one independent change."
```

A specialist's `description` does the parallel job by stating what the agent does, what to give it and what it reports.